The compare-prices skill belongs to Competitor Shop Tracker for Etsy, a Claude marketplace plugin for tracking competitor Etsy shops. It takes the seller's price and compares it with the prices of top Etsy listings for the same kind of product. Its stated use is for moments when a seller asks what others charge, or whether their own price is too high or too low.